Stop reasons and errors are different things in the Claude Messages API. A `stop_reason` is part of the body of a successful response, indicates why generation stopped normally, and arrives with a message. An error is a failed request: it has a 4xx or 5xx HTTP status code, points to a failure in processing the request, and comes with error details.